**The default permissions of the local Microsoft 365 connector**

Claude Desktop's local Microsoft 365 connector is configured through its `managedMcpServers` entry. That entry is where an administrator decides what Claude may read and change, and it offers three controls: adjusting the read scopes, granting write scopes, and blocking content by sensitivity label. A scope is a named Microsoft Graph permission that the connector asks for when the user signs in.

An entry that has no `scope` field gets the standard read set, ten scopes in all:

- `User.Read` reads the profile of the signed-in user.
- `Mail.Read` and `Mail.Read.Shared` read mail in the user's own mailbox and in shared mailboxes.
- `Calendars.Read` and `Calendars.Read.Shared` read events in the user's calendars and shared calendars, and find meeting times.
- `Files.Read.All` reads the OneDrive and SharePoint files that the user can access.
- `Sites.Read.All` reads the SharePoint site content that the user can access.
- `Chat.Read` reads the Teams chat messages that the user can access.
- `OnlineMeetings.Read` reads the user's online meetings.
- `offline_access` refreshes tokens without prompting the user again.

Filling in `scope` replaces this set. It does not extend it. The field, labeled **Access** in the admin console and in the in-app configuration window, becomes the exact list that the connector requests, together with `User.Read` and `offline_access`, which are included in every case. An administrator who adds an optional read scope or a write scope therefore has to list each standard scope that should remain. Every scope in the field also needs consent on the connector's app registration, and the two lists have to be kept in sync.